**If I tell the litigation-legal setup I don't have a reporting threshold yet, it leaves that blank and carries on, right?**

That's right. The cold-start-interview skill of the litigation-legal plugin, in Anthropic's claude-for-legal repository, tells Claude not to pretend that gaps are absent from the practice profile, the file written from your setup answers. Its reasoning is that it is "Better to leave `[PLACEHOLDER]` honestly than to invent a threshold." The `[PLACEHOLDER]` marker shows a part still to be filled in. The skill also tells Claude not to fight the user: if you say "I don't have that yet," Claude is to note it and move on.